For a company-history page, a developer at an architecture studio wants the Slack channels that use Claude listed oldest first, ideally 500 in one call. His first attempt fails with `400`.

The page size caused the error. On every list in the Claude Tag API, a beta available only to Claude Enterprise organizations, `limit` (`Limit` in the C# and Go SDKs) must fall within 1–100, and anything outside that range returns `400`. When he omits it, the page size is 20.

The ordering can't be requested either. All lists arrive newest first by `created_at` (`createdAt` in Java and PHP, `CreatedAt` in C# and Go), and the API offers no alternative order. To get his timeline, he sets `limit` to 100 or less, collects every page, and reverses or sorts the combined results in his own code.